# Troubleshooting Claude Code agent view

These entries cover agent view, the Claude Code screen for background sessions that `claude agents` opens. Because agent view is in research preview, the shortcuts named here may change.

**`claude agents` exited and no table appeared.** Check whether you declined the workspace trust dialog. Claude Code presents it before agent view when the directory has not been trusted yet, just as `claude` does, and a decline makes Claude Code exit. Run the command again and accept, which saves trust for the workspace and opens agent view.

**My follow-up message created a second row.** The input at the bottom of agent view always starts a new session, so the second prompt launched another session alongside the first. That session consumes subscription quota independently, as every session does. To answer an existing session, highlight its row with the arrow keys, press `Space` to open the peek panel, type the reply and press `Enter`. The reply is sent while you remain in agent view.

**The peek panel is missing most of the conversation.** This is expected. Peek shows only the most recent output or the question the session is waiting on, not the full transcript.

**`Esc` put me in a conversation when I expected my shell.** The destination depends on how you arrived. `Esc` normally returns to the shell, but after opening agent view by backgrounding a session with `←`, it returns to that session's conversation.

**`/bg` asks me to send a message.** The session is fresh and has no messages yet. Send one and run `/bg` again, or press `←` on the empty prompt, which works right away and also opens agent view.